# Initialization in the Zoom Apps SDK

The Zoom Apps SDK provides JavaScript APIs to web apps that run in Zoom's embedded browser. According to the zoom-apps-sdk skill in the partner-built Zoom plugin (in Anthropic's knowledge-work-plugins repository), every such app begins with `config()`, whose `capabilities` array names all the APIs the app intends to use:

```javascript
import zoomSdk from '@zoom/appssdk';

const configResponse = await zoomSdk.config({
  capabilities: [
    'getMeetingContext',
    'getUserContext',
    'shareApp',
    'openUrl',
    'authorize',
    'onAuthorized'
  ],
  version: '0.16'
});
```

The object that comes back holds three fields: `runningContext`, `clientVersion` and `unsupportedApis`. The third lists APIs that the user's version of the client does not support.

Four rules govern this step. No other SDK method may be called before `config()`. An API left out of `capabilities` is unavailable to the app. The capabilities requested must match the OAuth scopes set in Zoom Marketplace. Finally, the app should inspect `unsupportedApis` so that it can degrade gracefully.

The `runningContext` field identifies the surface of Zoom in which the app has been opened, and that surface determines which APIs apply. The most common value, `inMeeting`, denotes the meeting sidebar, where the full set of meeting APIs is available. A value of `inMainClient` means the main client panel, or Home tab, which offers no meeting context APIs. The value `inWebinar` marks the webinar sidebar used by a host or panelist, with both meeting and webinar APIs.